**Q: I thought managed MCP servers in Claude Desktop only get 10 seconds to start. Ours launches with `npx` and downloads packages the first time. How do I handle that?**

The 10-second figure is outdated. Claude Desktop v1.19367.0 (2026-07-07) raised the default startup timeout for managed local (stdio) MCP servers in third-party (3P) deployments from 10 to 120 seconds. That change fixed connection failures when a server command downloads packages on first run, with `uvx` and `npx` as the examples. The same release added a `startupTimeoutSec` option for these servers, so if the 120-second default doesn't suit your `npx` server, you can set its startup timeout yourself.